**It would save me a lot of setup to point Claude's browser toolset at my everyday profile, where I'm already logged in everywhere. Is that fine?**

No. With the beta browser toolset in the Claude Python and TypeScript SDKs, the profile must not be signed in to any account whose data or actions you wouldn't hand over to Claude.

The reason is `javascript_exec`, the toolset member that runs script in a page. That script carries the page's own authority, which means it has the page's cookies, its storage, and its signed-in sessions. Start from a fresh browser profile, and before signing it in to an account, decide whether you'd give Claude that account's data and actions.